A problem you understand and the will to solve it are what a person now needs to ship real software, Anthropic argued, rather than an engineering team or a CS degree. To go with that premise, the company promised attendees working demos and real code, along with the techniques behind each. This track of the May 7, 2026 event Code with Claude: Extended San Francisco was called the Builder stage.